A broken eval does not announce itself. It still produces confident-looking numbers for a Claude API application, and those numbers point in the wrong direction about which model, prompt or configuration is better. The damage multiplies under a hillclimb, the process of iterating on a system to raise its eval score. What gets "improved" in that case is an artifact of the eval, and nothing useful ships at the end.